After a private equity firm bought the company, a newly hired CFO at an industrial supplies business has to answer to the investors while modernizing a finance team that is curious about Claude. He wants advisers who already work in that world. Accordion is a financial consulting firm whose clients are private equity sponsors and the finance teams of their portfolio companies, meaning the businesses those sponsors own. It is listed on the Claude Marketplace service partners page with the Select tier label, among the experts organizations can bring in to roll Claude out. The CFO's own team is the kind of portfolio-company finance group that Accordion's listing names.